A homebrewing calculator on Claude Sonnet 5.6 sets `display` to `"summarized"` in `thinking`, so brewers can see how a hop schedule was chosen. Now and then a thinking block has no text. The developer treats this as corruption, deletes the block from the conversation and retries.

That handling is mistaken. Claude Sonnet 5.6 and Claude Opus 5.6 can return an empty thinking block with `"summarized"`, even in a response that ends normally. An empty block is valid as long as it has a signature, and the app should send it back to the Claude API like any other block.

To learn whether something did interrupt the reasoning, the code should check the stop reason. It shows whether a refusal or the output limit cut the reasoning off.